The eval-audit-and-sweep skill from Anthropic's "Picking the Right Model" workshop has an audit check named "Per-turn and per-call breakdown for agentic evals." It covers multi-turn or tool-using tasks, and it directs Claude to verify that token counts, cost and timing are recorded per model call and per tool call, not just as a single total for the episode. Without that breakdown, the checklist says, a slow tool or an expensive retrieval step is indistinguishable from a slow or expensive model.